**Remote compute at claude.ai/science**

**Remote compute** at claude.ai/science shows the machines you've connected to Claude Science and gives the steps to disconnect one from all chats. When you open a new chat, Claude asks to use the remote machine you used last. Select **Allow** to accept it, or connect a different machine from **Add compute**.